**Q: `apt update` fails with `NO_PUBKEY BAA929FF1A7ECACE` after I added the Claude Code repo. What went wrong, and how should I have caught it?**

That error is what `apt update` produces on Debian or Ubuntu when the download of the Claude Code signing key failed. Checking the key before you register the repository catches it, and also confirms that the key belongs to Anthropic:

```bash
gpg --show-keys /etc/apt/keyrings/claude-code.asc
```

gpg should print a single fingerprint, `31DDDE24DDFAB679F42D7BD2BAA929FF1A7ECACE`. To recover, make sure your network can reach `downloads.claude.ai`, fetch the key again, and repeat the gpg check:

```bash
sudo curl -fsSL https://downloads.claude.ai/keys/claude-code.asc \
  -o /etc/apt/keyrings/claude-code.asc
```